When Claude Sonnet 5 answers on claude.ai or in the Claude apps, it does so with a system prompt in place, and Anthropic makes that prompt available to read. To find it, look in the release notes of the Claude Platform docs, under the system prompts path. The entry for this model is the Claude Sonnet 5 system prompt page, https://platform.claude.com/docs/en/release-notes/system-prompts/claude-sonnet-5.